A reviewer at an online marketplace reads `arn:aws:iam::804820989669:root` in a trust policy and worries that anyone in that outside account could reach the bucket holding the company's Claude data.

The trust is narrower than that line suggests. In the Enterprise Frontier Safeguards (EFS) CloudFormation template, the ingest, read, maintenance, media-erasure and verify roles all add conditions to `sts:AssumeRole`:

- `aws:PrincipalArn` must match `arn:aws:iam::804820989669:role/anthropic-storage-broker-*`.
- `aws:PrincipalOrgID` must be Anthropic's AWS organization.
- `sts:ExternalId` must equal the value built from the stack's `OrganizationId` and, if set, `UserProfileId`.
- `sts:SourceIdentity` must be one that the role allows, such as `anthropic-efs-read` for the read role.

A caller has to meet all four. In the copy published for review, `o-xxxxxxxxxx` stands in for the real AWS organization ID, so that copy must never be deployed. The reviewer's team deploys the file that the Claude Console provides.